Graham is retiring an old automation and has shut down its agent, yet an MCP (Model Context Protocol) server keeps POSTing updates to the callback URL he registered months ago.

His subscription uses webhook delivery from the MCP Events extension (SEP-3415, created 2026-10-05), in which `events/subscribe` registers an `https` callback URL under a TTL, a lifetime that the client refreshes. There are two ways to end it. Calling `events/unsubscribe` terminates the subscription immediately. Alternatively, the client stops refreshing and lets the subscription expire at its TTL, so it lasts until that time passes.

One exception matters here: a server may grant a subscription with no expiry, and no-expiry subscriptions have to be unsubscribed explicitly. If Graham's is one of those, waiting will never end it, and he must call `events/unsubscribe`.